Parallelization, meaning running several AI calls or agents at once, is recommended by Anthropic's "Building Effective AI Agents" guide in two situations. The first is when a task divides into subtasks that can be processed simultaneously for speed. The second is when multiple perspectives are needed for higher-confidence results. The guide also states that on complex tasks with multiple considerations, AI models generally perform better when each consideration gets a separate call, which allows focused attention on each aspect.